**Budgeting tokens for a Claude API research agent. My spreadsheet has one row for the user's question and one for the answer. What rows am I missing?**

Several. The context window, which is all the text the model can reference while responding, has to hold both sides of the request.

On the input side, add rows for the system prompt, your tool definitions, and every entry in `messages`. That last row covers the earlier conversation along with any tool results, images, and documents inside it.

On the output side, the visible answer is only part of the total. Everything Claude generates for that turn counts, so give extended thinking a row as well.